**My parser assumes every field of a Bedrock memory store response is a filled-in string. Is that safe for Managed Agents?**

No, and Anthropic's own example response shows why. For the beta Retrieve a Memory Store endpoint on Amazon Bedrock (`GET /anthropic/v1/memory_stores/{memory_store_id}`), the sample has `archived_at` and `resource_arn` both set to `null`. The `metadata` field is an empty object, and `backend` is an object with `type` equal to `"managed"`. The top-level `type` is the string `"memory_store"`. This excerpt shows those five fields:

```json
{
  "archived_at": null,
  "backend": {
    "type": "managed"
  },
  "metadata": {},
  "resource_arn": null,
  "type": "memory_store"
}
```

Your parser should therefore accept `null` values and nested objects.